Suppose an Okta service app with Client ID `0oa1b2c3d4e5f6g7h8i9` should call the Claude API as an Anthropic service account, with the `workspace:developer` scope and tokens that last 600 seconds. Workload Identity Federation expresses this as a federation rule. The Client ID goes in `match.subject_prefix`, the service account in `target`, and the registered Okta issuer in `issuer_id`.

```json
{"name": "okta-pipeline", "issuer_id": "fdis_...",
 "match": {"subject_prefix": "0oa1b2c3d4e5f6g7h8i9", "audience": "https://api.anthropic.com"},
 "target": {"type": "service_account", "service_account_id": "svac_..."},
 "workspace_id": "wrkspc_...", "oauth_scope": "workspace:developer",
 "token_lifetime_seconds": 600}
```